Grace administers laptops for a publisher. A notice about three retiring settings showed on some machines and not on others, and she wondered whether the retirement had been called off.

It had not. For third-party (3P) deployments, which use the organization's own model provider, Claude Desktop v5.11492.0 (2026-11-12) removed the in-app deprecation warning about `coworkTabEnabled`, `chatTabEnabled` and `chatAdvancedFileAnalysisEnabled`. Versions 4.16336.0 to 5.1231.2 could still show it from November 17, 2026, which explains the mixed picture across her fleet.

The cutoff itself stayed in place. According to that release, from version 4.16336.0 on, the app stops reading these three settings at 12:00 PM PT on December 17, 2026. Grace searches her configuration for the three keys and doesn't count on them past that time, whether or not a machine displays the warning.